**New calls after each primary-thread stop**

New calls are the tool calls that open scripts make once the turn has stopped. On the primary thread of a Claude Managed Agents (beta) session with async tools, they fail and have no event at the budget and after a refusal. They can run after a `billing_error`, a `tool_use_limit_reached_error` (the tool use limit), a `compaction_limit_reached_error` (the compaction limit), or another `exhausted` error that counts as a stop, meaning a `session.error` whose `retry_status` type is `exhausted`. One exception follows a `billing_error`: the `auto` permission policy can deny a call because of that error.